The `anthropic.ModelClaude*` constants are typed model names shipped with the Anthropic Go SDK. They lag behind model launches, so a particular release may include constants only for previous-generation Claude models. Having a constant is no reason to pick a model. Before assuming that a current model has one, check the SDK release notes; the string id works regardless.

```go
Model: "claude-opus-5-6",
```